A subtitle-formatting service has two wishes for its Claude agent's tools: a default rule about asking permission, and an off switch for particular tools. The developer isn't sure whether these belong in the same part of the JSON.

They go in two parts of the `agent_toolset_20260401` entry, which sits in the `tools` array sent to `POST /v1/agents` in Claude Managed Agents (beta, `managed-agents-2026-04-01`). The `default_config` object holds a setting such as `permission_policy`. The `configs` array holds per-tool entries, each identified by `name`:

```json
{
  "type": "agent_toolset_20260401",
  "default_config": { "permission_policy": { "type": "auto" } },
  "configs": [
    { "name": "web_fetch", "enabled": false },
    { "name": "web_search", "enabled": false }
  ]
}
```

Here `{"name": "web_search", "enabled": false}` switches off only web search, and the entry above it does the same for web fetch. With `auto`, a call can pause for approval; an unwatched run should answer `deny`.